# Where Claude Code plugins are published

Claude Code installs plugins from marketplaces. A marketplace is a catalog of plugins that a repository defines in a `.claude-plugin/marketplace.json` file. Anthropic publishes the official marketplace, `claude-plugins-official`, along with topic-specific ones such as `anthropics/skills` and `anthropics/knowledge-work-plugins`.

Anthropic's catalogs cover only part of what is available. Many popular plugins appear in no Anthropic marketplace, because their authors publish them in marketplaces of their own. These are called third-party marketplaces. The usual form is a GitHub repository that holds `.claude-plugin/marketplace.json` at its root. A person who has heard of a widely used plugin and can't find it among Anthropic's listings should therefore look for the author's repository next.

The main difference for a user is oversight. Anthropic doesn't review third-party marketplaces. Before adding one, read the Claude Code guidance titled "Plugin security and trust", which explains what a plugin can do on your machine and how to review a plugin before you install it.

Publishing is open to users as well as to established authors. A Claude Code user can create a marketplace and run it alongside Anthropic's, so having your own catalog doesn't replace the official one.

| Kind of marketplace | Who publishes it | Example |
| --- | --- | --- |
| Official | Anthropic | `claude-plugins-official` |
| Topic-specific | Anthropic | `anthropics/skills` |
| Third-party | A plugin's author, without Anthropic's review | Usually the author's GitHub repository |